Noah, a UX researcher at a software company, wants to tell deliberate refusals from prompts that people simply walked away from in Claude Code. He assumed every press of `Esc` would be logged the same way.

It depends on the prompt. In the OpenTelemetry event `claude_code.tool_decision`, the `source` attribute records where a permission decision came from, and two values apply here.

`"user_reject"` is emitted when the user chose "No", or pressed `Esc` at a Bash, PowerShell or file permission prompt in the interactive CLI.

`"user_abort"` is emitted when the prompt was dismissed without an answer, such as `Esc` at an MCP tool or WebFetch prompt. In Agent SDK and non-interactive `-p` sessions, it includes interrupting the turn while a `canUseTool` or `--permission-prompt-tool` request is pending.

Both are treated as rejects, so Noah must group by `source` rather than `decision`.